**Can one Python helper cover slides, spreadsheets, Word files and PDFs with Claude's Agent Skills, or does each format need its own request code?**

One helper is enough. The Agent Skills quickstart requests for all four formats have the same shape on the Claude Messages API, and just two values differ: the `skill_id` and the user prompt. With `client` as your Python SDK client:

```python
def create_document(skill_id, prompt):
    return client.messages.create(
        model="claude-opus-5-6",
        max_tokens=16000,
        container={
            "skills": [{"type": "anthropic", "skill_id": skill_id, "version": "latest"}]
        },
        messages=[{"role": "user", "content": prompt}],
        tools=[{"type": "code_execution_20260521", "name": "code_execution"}],
    )

response = create_document("pdf", "Generate a PDF invoice template")
```

Pass `pptx` for a presentation, `xlsx` for a spreadsheet, `docx` for a Word document or `pdf` for a PDF. The model, the token limit of 16000 and the code execution tool stay fixed.